**Q: I need to attach a document to a Zoom quote through the Commerce API, but I can't find an upload call under Quote. Where is it?**

File handling for quotes and deal registrations is under the Platform tag of the Zoom Commerce API. The partner-built Zoom plugin's Commerce reference in anthropics/knowledge-work-plugins lists three operations there:

```
POST /commerce/file
GET  /commerce/files/{associatedReferenceId}/details
GET  /commerce/files/{documentReferenceId}
```

`POST /commerce/file` (`uploadFile`) uploads a PDF attachment in the context of a deal registration or quote. The details call (`allFileDetails`) gets details of all files associated with a quote or deal registration. The last call downloads a file associated with a quote or deal registration, and its operation ID is listed as `downloadFile.` with a trailing period.